Tomás coordinates volunteers for a food bank and wants to extend a delivery scheme from one neighborhood to the whole city. He can't tell whether to start smaller, or how much growth the scheme can take.

The Claude marketplace plugin "What If the Scaler Built This", by Lex from SigmaStudioz, addresses that kind of decision. According to its listing, it is about changing the scale of a plan before committing, and it looks at four things:

1. The smallest real test that can fail.
2. The multiple at which the plan breaks.
3. Isolated parts rolled out in waves.
4. A runaway check on automation that acts alone.

The first item speaks to Tomás's question about starting smaller, and the second to his question about growth. The plugin's page on claude.com has an "Add to Claude" link.